**The `type` value in a deleted-credential response**

*My response handler switches on the `type` field. I assumed deleting a vault credential through the Claude API would give me something like "deleted". Is that right?*

Not quite, because the string is more specific. Deleting a vault credential with the beta endpoint `DELETE /v1/vaults/{vault_id}/credentials/{credential_id}` returns a `BetaManagedAgentsDeletedCredential` object, the confirmation of a deleted credential, and its `type` field has the value `"vault_credential_deleted"`. Match on that exact string in your handler:

```json
"type": "vault_credential_deleted"
```

Once that case matches, `vault_credential_id` in the same object tells you which credential was deleted.